**`traces.content_mode` and `traces.max_content_bytes` side by side**

`traces.content_mode` and `traces.max_content_bytes` are the Anthropic SDK's two OpenTelemetry options for span content.

| Option | Purpose | Default | Environment variable |
| --- | --- | --- | --- |
| `traces.content_mode` | Include prompts and responses with the value `content` | `metadata_only` | `ANTHROPIC_OPEN_TELEMETRY_TRACES_CONTENT_MODE` |
| `traces.max_content_bytes` | Change the content limit per span | 0.75 MB | `ANTHROPIC_OPEN_TELEMETRY_TRACES_MAX_CONTENT_BYTES` |

Streams add one condition. With `content` selected, a stream's span has the model response only when the stream is read with `messages.stream()` in Python, or with the matching method in another SDK language.